**If two telemetry destinations cover the same workspace, which one gets the spans?**

*My understanding was that each workspace owns a single telemetry destination. Now I see two in our setup that both include our production workspace. Does one win?*

Neither wins; both receive the spans as long as both are enabled. In the Claude API's beta organization endpoints, a telemetry destination (an OTLP/HTTP endpoint for OpenTelemetry spans) is owned by the organization rather than by a workspace, and it covers some set of workspaces.

Spans from a workspace are delivered to every destination that meets two conditions: it is enabled, and it covers that workspace. To see where each of your two stands, call `GET /v1/organizations/telemetry_destinations/{destination_id}` for each and read the `state` and `workspaces` fields.